Existing integrations paying $10 / $50 per million tokens with $0.25 cache reads (0.025 times input) and $5 / $25 batch rates can keep running on the prior Fable, which Anthropic continues to serve. That model offers a default 1M context and up to 128K output tokens. It is Claude Fable 5.1, addressed as `claude-fable-5-1`. For a fresh project, the recommended choice is its successor Claude Fable 5.2, `claude-fable-5-2`.